**Audits, updates, releases and search across Sanity projects**

Running a content audit, updating documents, coordinating a release and locating something across several projects are the tasks that one Claude marketplace listing groups in a single sentence: "Run content audits, update documents, coordinate releases, and find anything across your projects." The projects in question are a user's Sanity projects, and the listing that makes this claim is the one for the Sanity connector, which brings structured Sanity content into reach from Claude.